An administrator relying on `chatSessionRetentionDays` to delete new conversations on Windows PCs set up with the older .exe installer needed a different setting after 2026-12-29. In third-party (3P) deployments, Claude Desktop v20.10192.0 brought tasks to those installs, lacking a shell, and treated new conversations there as tasks. Their deletion was therefore governed by `taskSessionRetentionDays`.